The Safety Cases API, the beta interface for reading and answering the Safety Cases that Anthropic sends, has a rate limit on message reads for Claude Platform on AWS and Claude Models on Google Cloud (Anthropic managed). Each organization on those platforms can send 40 message reads per minute. Any read beyond that number gets a 429 error.